The leave-as-is rule for Enterprise Frontier Safeguards (EFS, in beta) customer-owned storage covers the objects Anthropic writes to an Amazon S3 bucket. It extends to leftovers under `slab/`, `slab-manifest/`, and `media/`, the objects that no lifecycle rule in the setup files deletes, while a workspace uses the bucket. If you can't keep them, contact your Anthropic account team. The exception is when you are deleting the bucket's storage destination.